A systems administrator at an investment firm is asked by the research group to hook Claude up to the firm's market data and index providers, and to make those links easy for the whole team to pick up.

Anthropic's instructions in "Cowork and plugins for finance" point to the connector directory in Claude's settings. That is where users go to connect Claude to FactSet, MSCI or their other enterprise data sources. FactSet and MSCI are reached through MCP connectors, which give Claude direct access to institutional data platforms. From the directory, admins can do two things: authorize connections, and bundle them into plugins for their teams. For this request, the administrator would open the directory, authorize the FactSet and MSCI connections, and then bundle them into a plugin for the research group.